A platform engineer plans to upgrade a dependency across several hundred services in one monorepo. She wants many agents working on it together, but she has no idea how many tokens the full job will consume.

Her plan points to dynamic workflows, a Claude Code feature in research preview that orchestrates agents. The Claude Code article "Loop engineering: Getting started with loops," from June 30, 2026, warns that dynamic workflows can spawn hundreds of agents. Its recommendation is to pilot before a large run: gauge usage on a smaller slice of the work first. She could run the workflow on a handful of services, check what it used with `/workflows`, which shows each agent's token usage, and then decide whether and how to launch the upgrade on the rest.